The `breakdown-diagnosis` skill in Claude for Manufacturing sets `safety_flagged: true` when the evidence shows any of six triggers, and it records which one, with its evidence, in `safety_reason`:

- a seized or locked rotating part: spindle, chuck, bar feeder, conveyor
- a defeated, bypassed or failed guard or interlock
- stored energy: springs, counterweights, a part under load, a raised axis
- hydraulic or pneumatic pressure that has to be bled before work
- an electrical fault: a trip, a burnt smell, exposed or damaged wiring
- a fault cleared by restarting rather than fixed, now repeating